**Q: I like to model SDK integrations as state machines. What states and transitions should I track for a Zoom Meeting SDK app on Windows?**

The authentication guide in the Zoom plugin for Claude, found in Anthropic's knowledge-work-plugins repository, uses six states. The app begins UNINITIALIZED and becomes INITIALIZED through `InitSDK()`. Calling `CreateAuthService()` plus `SDKAuth()` moves it to AUTHENTICATING. When the `onAuthenticationReturn` callback delivers `AUTHRET_SUCCESS`, it reaches MEETING READY. From there, `Join()` or `Start()` leads through JOINING to IN MEETING, which is entered when the `onMeetingStatusChanged` callback reports `MEETING_STATUS_INMEETING`. The guide labels IN MEETING as "Controllers OK", meaning that meeting controllers such as `GetMeetingAudioController` are usable there. Two of the transitions depend on callbacks, so the app has to wait for them.